When the whole conversation history in Claude Code is charged as uncached input turn after turn, yet every request through the gateway succeeds, the gateway may be discarding the prompt caching markers. It can do so by stripping them outright or by flattening block-form system content into a plain string. In either case the `cache_control` marker that Claude Code sent does not survive the trip through the gateway.